# Post-incident review: one-minute gateway tokens on a self-hosted Claude Managed Agents server

*This is an illustrative scenario.*

**Setup.** The server ran with `inference.provider: gateway`. Of the three values of `inference.credentials.supplier` (`env` for one long-lived key, `oauth_exchange` for short-lived tokens, `azure` for Microsoft Entra ID tokens issued to the server's own Azure identity), the team had chosen `oauth_exchange` and had configured a token exchange.

**What changed.** The identity team shortened `expires_in` in the token endpoint's responses to 60 seconds. The `exp` claim inside each token still lay 15 minutes ahead.

**Why the server refused the tokens.** Two defaults combined:

1. `inference.credentials.exchange.expiry` was `expires_in`. Under that value, the server compares the response's `expires_in` with the token's `exp` claim and takes the earlier, so it saw a 60-second lifetime.
2. `inference.credentials.renew_before` was `90s`. This is how long before expiry the server stops using a cached token and gets another for the next model call. Any token that is valid for less than this value is refused, and 60 seconds is less than 90.

**Options considered.**

- Lower `renew_before` below the tokens' lifetime.
- Set `expiry` to `jwt_exp`, which makes the server read the `exp` claim alone.
- Ask the identity team to restore a longer `expires_in`.

**Fix.** The identity team confirmed that 60 seconds was the intended lifetime, so the team kept the default `expiry` and lowered the margin:

```yaml
inference:
  credentials:
    renew_before: 30s
```

**Follow-up.** The token lifetime and `renew_before` are now reviewed together whenever either one changes.